**Building a compatibility matrix for image support: model × cloud. Which cells are "no"?**

None of them. Every supported platform lists all Claude models for vision (image input), so a model axis tells you nothing. Use these three columns instead:

- **Image source types:** base64 only on Amazon Bedrock, Amazon Bedrock (bedrock-runtime), and Claude Models on Google Cloud (Google managed).
- **Size limits:** for the Messages API, 5 MB per base64-encoded image and a lower total request size on both Bedrock platforms; a request size limit below the Claude API's on the Google-managed offering.
- **Supported APIs:** the Messages API on all platforms; Claude Managed Agents listed on the Claude API, Claude Platform on AWS, Claude Models on Google Cloud (Anthropic managed), and Amazon Bedrock.